A command-line tool writes commit messages with Claude, and its developer wants the terminal to show nothing but the result. The developer silences the Anthropic TypeScript SDK's logging, yet a warning about a deprecated model still prints.

```typescript
const client = new Anthropic({
  logLevel: "off"
});
```

The `'off'` level shows no log messages, but deprecation warnings are an exception. They can appear at any log level, including `'off'`.

Supplying a custom logger through the `logger` client option doesn't capture this warning either. For warnings about a deprecated model or a deprecated `thinking` setting, the SDK uses `console.warn`, even when a custom logger such as pino is set. A developer searching the custom logger's output for such a warning is looking in the wrong place, since it goes to the console. The warning points to the request itself, so the thing to review is the model or `thinking` setting that the tool sends.